A developer running a clothing shop's assistant on an earlier model sees store data appended to messages he did not write, and sometimes a second request after he asked for a price change.

That is host-side grounding in `merchant_agent_sdk`, the Agent SDK runtime of the merchant agent in Anthropic's anthropics/commerce-agents repository. For earlier models, `run_turn` runs the reads that the grounding rules call for and appends their results to the message. When a change request ends with nothing staged, it sends the staging reminder as a second pass. Closing the turn is handled by a hook: on an earlier model, a post-tool-batch hook ends the turn on its chips, while on an older CLI the model writes a closing line instead. The README does not name the specific model versions.